`skill_display_name` is the field in Get Skill Usage rows (beta, `GET /v1/organizations/analytics/skills`, Claude Enterprise plan) that gives a readable name when `skill_name` is an opaque id. It resolves for organization-shared skills and for skills delivered by the organization's own plugins, meaning those from its plugin marketplaces and its library. A plugin skill's name appears without the 'plugin:' prefix. The row for the literal 'unknown' bucket receives the fixed label 'Unknown skill'. Resolution requires that display-name resolution is enabled for the organization and that the name can still be found.